A recruiter-tools developer has just scheduled an interview on a hiring manager's Zoom account and is building the confirmation record. She asks what information she gets back once the meeting exists.

The Zoom plugin's `createMeetingForUser` example, which posts to Zoom's create-meeting endpoint, picks eight fields out of the response and returns them:

```javascript
return {
  id: response.data.id,
  topic: response.data.topic,
  start_time: response.data.start_time,
  join_url: response.data.join_url,
  start_url: response.data.start_url,
  password: response.data.password,
  host_id: response.data.host_id,
  host_email: response.data.host_email
};
```

Her record can therefore hold the meeting's `id`, `topic` and `start_time`, the two links `join_url` and `start_url`, the `password`, and the host's `host_id` and `host_email`. Any other part of Zoom's response is dropped by this function, so she would add a line to the returned object if she needed more.